Long meeting summaries at an architecture firm occasionally ended in the middle of a sentence. The analyst who scripted them in Python with Claude on Amazon Bedrock suspected a bug in her printing code and spent an afternoon checking it.

A quicker diagnosis is in the response itself. Claude reports a stop reason with every reply, and `"max_tokens"` means that generation hit the output limit. That differs from `"end_turn"`, which means that the model finished its response. A short check tells the cases apart:

```python
if response["stopReason"] == "max_tokens":
    print("Reply hit the output limit")
```

The check also matters in tool use loops. A loop that breaks whenever the stop reason is not `"tool_use"` exits on `"max_tokens"` just as it does on `"end_turn"`, so she has to test for the value herself to notice the difference.